Sometimes a developer wants only uncommitted work checked, sometimes only committed changes, sometimes everything, and sometimes a comparison with a particular branch such as `main`. All four review scopes are available in Claude Code through a single command:

```
/coderabbit:review
```

That command comes from CodeRabbit, the AI-powered code review plugin listed in the Claude marketplace, which operates on Git repositories.